Semantic search on the Zoom MCP server sometimes returns no useful results. The troubleshooting guide in the partner-built Zoom plugin for Claude names four common causes: AI Companion features were not enabled for those meetings, the query is too narrow, the date window is too narrow, or the meeting is easier to locate through the `recordings_list` tool. Its four fixes are to enable Smart Recording and Meeting Summary, widen `from` and `to`, try shorter search terms, and fall back to `recordings_list`.